**When a new or edited style file has no effect in the Claude Code terminal**

A style file written or modified while a terminal session is open is not picked up until Claude Code has been restarted, because style files are read at startup. After the restart, two routes activate the style: choose it in the `/config` menu under **Output style**, or pass its name to the `/output-style <style>` command. This applies to custom output styles, the Markdown files in which you define Claude's role, tone, and response format for a session.